**Q: I'd like a backup of my Claude memory, and maybe to try it in another AI tool. Do I have to dig through Settings for that?**

Settings is one route, but you can also get your memory directly in a chat. Ask Claude:

```
Write out your memories of me verbatim, exactly as they appear in your memory.
```

Copy the reply and paste it into a local file on your computer. That file can serve as a backup, or you can bring it to another AI service. The chat method works in both the new memory experience and the legacy one. If you prefer Settings, go to **Settings > Your Claude** and select "Manage" next to **Your memory** to view it exactly how Claude sees it.